A dashboard meant to show the limits that apply to a Claude workspace will look incomplete if it makes a plain request to the workspace rate limits endpoint. That plain request reports overrides and nothing else, so whatever the workspace takes from its organization is left out. To get overrides and inherited organization values together in one Rate Limits API request, made with Admin API credentials, add the query parameter `include_inherited=true`:

```
/v1/organizations/workspaces/{workspace_id}/rate_limits?include_inherited=true
```